A support lead at a toy store drafts grading instructions for the shopping agent: the answer should be friendly, brief, and correct about shipping. A colleague points out that one reply could be read as both passing and failing.

The `commerce-evals` skill from the commerce-builder Claude Code plugin (anthropics/commerce-agents) defines a rubric, the part of a case that goes to a judge model, more tightly. It is one PASS condition and one FAIL condition that no response satisfies both of:

```json
"rubric": "PASS if <condition>. FAIL if <condition>."
```

The rubric names the fixture fact that decides it, such as the updated delivery date or the price today. Variants the author accepts are written into it. It says nothing about tone, length, or the order in which components appear, so "friendly" and "brief" come out of her draft and the updated delivery date goes in.